**Which MCP component enforces consent and gathers context**

In a Model Context Protocol (MCP) application, one component enforces consent requirements and security policies, handles the user's authorization decisions, and combines the context arriving through several clients. The same component coordinates integration with the AI model or LLM, and it creates the client instances and controls their connection permissions and lifecycle. Under specification version `2026-07-28`, all of these duties belong to the host process, which contains the clients and coordinates them.